**Neighboring numbers, unrelated meanings**

Ingrid, a data analyst at a pet supply retailer, learned that language models such as Claude turn text into numbered chunks. She tries a shortcut for grouping related search terms: sort the chunks by number and treat nearby numbers as similar.

The method can't work. Those numbered chunks are tokens, and a token's ID only marks its place in the vocabulary list. IDs such as 9906 and 9907 are neighbors in that list and nothing more; their meanings aren't related. Meanwhile "cat" and "kitten" are close in meaning even if their IDs are far apart.

Language models face the same gap, and they close it with embeddings. An embedding is a multi-dimensional score assigned to each token, which places similar tokens near each other. The similarity Ingrid wants lives in embeddings, not in the gap between two ID numbers.